Code that points Claude to images by web address, or by a Files API `file_id`, needs changing before it moves to certain cloud platforms. Neither kind of reference is available on Amazon Bedrock, including its bedrock-runtime variant, nor on the Google managed version of Claude Models on Google Cloud. There, the image has to be encoded and carried in the request body, which means an `image` content block whose source has the type `base64`.